**Q: My Python Agent SDK app runs in auto mode, and tool calls get denied whenever the safety check isn't available. Can a person decide instead?**

Yes, for some of those calls. Set `ask_when_auto_mode_cannot_check=True` in `ClaudeAgentOptions` (the default is `False`). Calls that auto mode's safety check can't cover then reach `can_use_tool`, your tool permission callback, rather than being denied.

Turn it on only when a person answers that callback, because any call it allows runs unchecked. Claude Code also keeps denying some calls on its own, for example when the check times out. If the session loads any custom auto mode block rule, Claude Code denies all of these calls. The option needs Python Agent SDK 0.2.194 and Claude Code v2.1.339 or later.